**How to set up an Amazon S3 bucket for EFS customer-owned storage in the Claude Console**

This procedure connects an Amazon S3 bucket to Enterprise Frontier Safeguards (EFS, in beta), so that a workspace's Sealed Safety Data is kept in your own cloud account.

First, line up three things:

- Confirm that your organization has EFS. Open platform.claude.com/settings/programs in the Claude Console and look for EFS with a **Configure** button.
- Find an Organization Admin in the Claude Console. That person obtains the setup file and connects the bucket.
- Pick a cloud account. Anthropic's recommendation is a dedicated account that contains this bucket alone and that has never served customer-owned storage for a different Anthropic organization. An account with other buckets in it is also allowed.

Then work through four steps in order:

1. Change your cloud organization's policies so that select external accounts are allowed access.
2. Create the bucket and the encryption key for it.
3. Create the roles through which Anthropic gets access to the bucket.
4. In the Claude Console, connect the bucket and test the setup.

The cloud resources are created in your own account, and the connection is made afterwards in the Console. The Console's **Connect storage** dialog does two jobs along the way: it hands out the setup file, and it runs the test of your setup. After the test passes, the bucket is ready to be used in a workspace.